**`Sign in again` messages in Claude Code and what kind of error each is**

`Sign in again to continue`, when it appears on a card in the Code tab, is a wrapper and IDE error. So is `Sign in again to use Claude Code` in a banner in the Code tab. Wrapper and IDE errors are printed by the program that launches Claude Code, not by Claude Code itself. The similar-looking `Authentication required · Sign in again to continue` belongs to a different class: it is a Claude Code authentication error.